On her first day, Fatima, a new sales operations specialist, opens the Claude desktop app on a laptop that IT configured in advance. She isn't sure how to log in, and she asks the administrator how often she will have to repeat it.

Her company deployed Claude Desktop on 3P (Claude Desktop with a third-party inference provider) with a configuration that uses AWS sign-in for Claude Platform on AWS. On a device that received this configuration, she clicks **Sign in with AWS** the first time she opens the app. She signs in through the company's IAM Identity Center, and her own AWS credentials then sign her requests.

How long she remains signed in is governed by IAM Identity Center, through its **AWS access portal session duration** setting. An administrator who wants longer or shorter sessions adjusts that value.